**An MCP server skipped with a warning because of its name**

When a previously configured MCP server is skipped with a warning in Claude Code, its name is one possible cause. Version 2.1.128 (May 4, 2026) set aside a server name as reserved, and servers already using it were not exempted. The reserved name is `workspace`, so a server called that needs a different name to avoid being skipped.